**Q: Before I wire this up, what do real-looking values look like when the Claude API returns a role's permissions? I expected actions like "read" or "write".**

The example 200 response for the List Compliance Role Permissions endpoint (`GET /v1/compliance/organizations/{org_uuid}/roles/{role_id}/permissions`) uses `claude_code` as its action. The permission in its `data` array is:

```json
{
  "action": "claude_code",
  "resource_id": "a1b2c3d4-e5f6-4789-a012-3456789abcde",
  "resource_type": "organization"
}
```

Here `resource_type` is `organization` and `resource_id` is a UUID, so the entry permits `claude_code` on the organization resource with that identifier. All three fields are typed as strings, and these values illustrate one permission rather than every possible one.